**Surely an agent update in Claude Managed Agents is idempotent? If I replay an already applied request, `version` and all, the values match what's stored, so it ought to succeed.**

It won't succeed once that `version` is out of date. Say you sent this body to `POST /v1/agents/{id}` while the agent was at version 2:

```json
{"version": 2, "system": "You summarize meeting notes."}
```

The change moved the agent to version 3. Replaying the request returns a 409, because the supplied `version` must match the agent's current version even when every field you send already equals the stored value. Handle the 409 by re-reading the agent with `GET /v1/agents/{id}` and retrying with the current version if a change is still needed.